Shared state between trials of a Claude API eval means anything that one trial leaves behind for the next, where a trial is one repetition of one case. It causes three problems. The side effects of one case leak into the score of another. An agent can read hints left by an earlier run. Results become dependent on the order of execution. Starting each (case, rep) from a fresh environment removes the carry-over.